The request field named `thread` is how a Claude API call asks for a message thread, which lets calls after a conversation's first send only new messages. Its value should match the documented request shapes and should never be guessed. A thread also holds some request fields fixed, does not support every feature, and has errors of its own, and an SDK helper exists for it. Whether the thread's data retention is acceptable is for the developer to decide before using it.